**`project_doc` is always `text/plain`**

`project_doc` attachments in the Claude Compliance API (Claude Enterprise) hold plain text, and every one is `text/plain`. The filename doesn't change that, as this Markdown-named entry shows:

```json
{
  "id": "claude_proj_doc_01YnT8sBcWvUtXzQpMkRfDgH",
  "created_at": "2026-04-10T08:09:11Z",
  "filename": "requirements.md",
  "mime_type": "text/plain",
  "type": "project_doc"
}
```

The category also takes in documents that claude.ai converts to text when they are added to a project, a Word file for instance. Such a document isn't a `project_file`, and its content comes from Get project document content.